Every Monday, Dev copies text out of his nonprofit's grant documents and pastes it into Claude piece by piece. He would rather have Claude look the documents up where they live in his Google account.

The Google Drive connector does that, and setup is short:

1. Open the Connectors directory in claude.ai at claude.ai/customize/connectors.
2. Find **Google Drive** and select it to open its page.
3. Select **Connect**, **Connect to Claude**, or **Add**, whichever the page shows.
4. Sign in to the Google account and grant the requested permissions.

When sign-in finishes and Dev is back in Claude, Google Drive appears in the list of his connectors with no **Connect** button, which tells him the setup is complete. If his nonprofit is on a Team or Enterprise plan, Google Drive won't appear in his connector list until an Owner adds it for the organization.